**Just checking: the warning step before delivery in the ip-legal takedown skill appears on every run, even if I've used it many times?**

Correct. The takedown skill in the ip-legal plugin of Anthropic's claude-for-legal repository lists bypassing the gate among the things it does not do, and states: "The gate runs every time in `--send` and `--counter` modes." The gate, which the skill calls the loud gate, is a warning and confirmation step that runs before any final output is written. In `--send` mode, which drafts a §512(c)(3) takedown notice, it covers perjury and §512(f). In `--counter` mode, which drafts a §512(g)(3) counter-notice, it covers the perjury statement and the federal-jurisdiction admission.